**Where to look up batch discounts and caching rates for Claude models**

Estimating the cost of a Claude API workload that uses batches or prompt caching takes more than the base input and output prices. The batch discount matters, and so do the caching rates, including the price of a cache read, which varies from model to model. These figures are part of the complete price list on Claude Platform's Pricing page, found at https://platform.claude.com/docs/en/about-claude/pricing.